More confidence, higher productivity and more willingness to take on challenging writing projects were the benefits that writers consistently reported, as Anthropic's case study tells it. Those reports came from business professionals, academics and creative writers, who make up the varied user base of Lex, a writing platform whose AI assistance is provided through Claude.